# Briefing: how the asset-comps skill records evidence

**Scope.** This briefing covers `findings.json`, the Phase 2 research file of the asset-comps skill in the anthropics/life-sciences GitHub repository.

**The citation fields.** Findings are backed by three fields: `source_url`, `source_type` and a verbatim `quote`. An additional source goes in `other_sources`, where `supports` names the field that it backs, such as mechanism, limitations or commercial. Licensed records are the exception: for them, the `licensed` exception in `00-research-standards.md` is followed in place of `source_url` and `quote`.

**Efficacy.** A competitor's `efficacy` is a list, and every entry carries its own citation:

```json
{
  "primary_endpoint": "[endpoint]",
  "population": "[population and line of therapy]",
  "comparator": "[comparator]",
  "result": "[specific numbers with CI if available]",
  "trial": "[NCT# or trial name]",
  "head_to_head": "[true/false]",
  "source_url": "[URL]",
  "source_type": "[type]",
  "quote": "[verbatim]"
}
```

CI stands for confidence interval.

**Safety.** `safety` is a single object. It names the trial or the label, the population and the comparator. It lists key adverse events in `key_aes`, each with an `ae` name and an `incidence`, and it gives the `black_box` status as true, false or none.

**Landscape.** The `landscape` list holds findings organized by topic. Each entry states a `claim` under one of four `topic` values, `soc_outcomes`, `unmet_need`, `combinations` or `failure_reason`, and is supported by a URL, a source type and a verbatim quote.